Advolve, a company that automates digital customer acquisition with Claude, counts major enterprises among its clients. Co-founder João Sobreira named two of them in Anthropic's case study: “We’re trusted by some of the largest companies in Brazil, such as iFood and Cogna, validating our impact and scalability.” The case study attributes these enterprise clients to the effectiveness of Advolve's system.